**Disconnecting an Enterprise Grid from Claude Tag**

Disconnecting a Slack Enterprise Grid is an Owner action that applies to every workspace in the grid without a workspace pairing of its own. Claude stops responding in those workspaces, and they lose the same data as in a workspace disconnect (sessions, transcripts, memory, channel routines, artifacts, scopes, and account links), plus the app's installation credentials. Individually paired workspaces stay connected and keep their data until they are disconnected. Until all of them are, some other grid data can stay, such as members' account links and the sessions, memory, and routines in channels shared across the grid's workspaces.